**When a Claude Enterprise organization can't self-enable HIPAA**

Being on a Claude Enterprise plan doesn't guarantee that HIPAA can be switched on from organization settings. Some organizations are told to request it from Anthropic Support instead, and HIPAA stays off until the HIPAA Compliance section displays its checkmark. The Primary Owner finds out which next step applies by reading a hover message. That message appears on the grayed-out "Enable" button in the HIPAA Compliance section, under Organization settings > Data and privacy.